**Reaching a private MCP server: check your platform**

In Claude Managed Agents (beta), Anthropic is the party that connects to an agent's MCP servers, and a private server can be reached through a tunnel. Users of Claude Platform on AWS or Claude Models on Google Cloud (Anthropic managed) can't take that route, and swapping between a cloud environment and a self-hosted sandbox doesn't change this. The Claude API is the only platform with MCP tunnels, a research preview feature that requires requesting access.